The zoom-video-sdk-flutter skill, from the partner-built Zoom plugin in anthropics/knowledge-work-plugins, gives Flutter developers a rule about Zoom Video SDK credentials: "Keep SDK credentials server-side; generate JWT token on backend." It also describes joining a session as a "tokenized session join flow", the label it gives to its Session Join Pattern example in `examples/session-join-pattern.md`.